**Q: monday.com agents for competitive intelligence: what do they do?**

For marketing's competitive intelligence work, monday.com mapped two agents, according to an August 2026 claude.com article on its agent-first rebuild around Claude. The Competitive Intelligence Agent monitors competitors, detects and categorizes signals, and sends alerts and weekly briefings. The Battlecard Agent updates battlecards on approved signals and notifies sales immediately. Approval is the condition on the second agent's job, since its updates follow signals that have been approved.